**Two content block unions: 21 more and 15 more**

Three named types plus 21 others make up one content block union in Claude's beta Messages API. Its named members are `BetaTextBlockParam`, `BetaImageBlockParam` and `BetaRequestDocumentBlock`, and the union is `BetaContentBlockParam`. A second union combines three named types with 15 others. There the named members are `BetaTextBlock`, `BetaThinkingBlock` and `BetaRedactedThinkingBlock`, and the union is called `BetaContentBlock`.

```
BetaContentBlockParam: 3 named types or 21 more
BetaContentBlock:      3 named types or 15 more
```